**Q: I'm new to this. When does the Zoom plugin's high-volume design want me to use queues, and at what point do I check that a webhook is real?**

Two core rules of the High-Volume Meeting Platform use case answer this. On queues, it says to queue everything that touches Zoom when you need backpressure control, meaning control over how fast work reaches Zoom. That need is the condition attached to the rule. On webhooks, verify the signature before the durable write. The architecture reflects the order: Signature Verification comes ahead of the Durable Queue in webhook ingress. Both rules come from the Zoom plugin, a partner-built Claude plugin kept in Anthropic's knowledge-work-plugins GitHub repository.